**From a vague request to an exact one**

A request like "fix my essay" could mean correcting spelling, shortening the text, or reworking the argument, and an assistant that knows nothing of the writer or the assignment has no stated basis for choosing. Saying "correct the grammar and leave the structure unchanged" removes that ambiguity. This is what Anthropic advises for effective prompt design with its AI model Claude: describe, in very specific terms and in conversational English, exactly what Claude should do.